"Claude", used alone as a label, is permitted in products that integrate Claude Managed Agents (beta) when it appears within a menu already labeled "Agents". The allowance is tied to that placement. A menu titled "Agents" containing an entry that reads "Claude" meets the condition. For dropdown menus in general, the branding guidelines prefer "Claude Agent", and names such as "Claude Code" or "Claude Cowork" remain not allowed.